**Q: What fields come back per row when I group Claude Enterprise cost by project and tag, and how do I read the tag when there isn't one?**

In this beta Usage and Cost Analytics API report, rows arrive in the response's `data` list. Each has `starting_at` and `ending_at`, a `group` object, and a `cost` object. The `group` holds `claude_project_id` and the tag value at `tags.claude_project.<tag key>`. The `cost` holds `currency`, `amount`, `list_amount` and `requests`. With the Python SDK, fall back to empty dictionaries so that absent tags don't raise an error:

```python
for row in rows:
    tags = row.group.tags or {}
    cost_code = tags.get("claude_project", {}).get("cost_code")
    print(f"{row.group.claude_project_id}, {cost_code}: {row.cost.amount}")
```

Here `rows` is the result of `client.beta.organization.analytics.cost.list`, and `cost_code` is the tag key.